When Claude is connected to an Elastic Cloud Serverless project to search and analyze data in natural language, the component that powers the work is Kibana's MCP Server. That attribution comes from the Claude marketplace listing for the plugin that makes the connection, which is named Elastic Cloud Serverless. The listing applies the statement to every capability it advertises.